**Q: Our legacy app has basically no tests, which is embarrassing but true. Doesn't that rule out verifying an AI port against the original?**

Not according to Anthropic's July 2026 guide to code migrations with Claude Code. It says a missing test suite doesn't block step 6, where the new program's behavior is matched against the old one. Its advice: "If you can't inherit a referee, have Claude build one." A referee here means a mechanical check such as a test suite or a diff. The original codebase is the ground truth either way. Mike Krieger's Python-to-TypeScript migration is the example: Claude wrote a script that ran 7 real-world scenarios on both codebases and diffed the results.